**Q: With exact matching turned on in Claude Code, what happens to the Default model option? And can I list `opusplan` or `default` in the allowlist?**

Listing them does nothing. When `availableModelsMatch` is `"exact"`, Claude Code ignores the entries `best`, `opusplan` and `default` in `availableModels`, the list of models users can select.

The Default option is limited to the listed models whenever the list names at least one model or family. That differs from the default `"prefix"` matching, where Default can still resolve to a model outside the list unless you use `enforceAvailableModels`.

`availableModelsMatch` requires Claude Code v2.1.283 or later and takes effect only in managed settings. In user, project or local settings, or in `--settings`, it is ignored with a warning.